A freelance consultant is setting up Claude Code for a client who trades on a Vietnamese marketplace. Before adding anything, he wants to tell the client exactly what pieces will be installed.

The Eno.vn plugin, listed in the Claude plugin marketplace, has four parts. One is a connector, the link to an outside service, named "Eno Vn"; it connects to eno.vn, a marketplace in Vietnam. The other three are skills, each describing one kind of task and when to use it. The chat-and-offers skill handles conversations with buyers and sellers, along with offers in VND (Vietnamese dong). The find-a-rental skill looks for a flat, house or room to rent in Vietnam. The sell-on-eno skill lists and manages a shop's items, rentals, services or jobs. The consultant can therefore report one connector and three skills.